While assembling a warehouse-inventory assistant, a developer copied a helper agent from an older project. Adding it to the lead agent's list produced a 400 validation error. The copied helper had a setting for where inference runs, and the lead had none.

That setting is the inference geography, `inference_geo` in the `model` of an agent definition. Claude Managed Agents (beta) requires agreement: the lead agent and every saved agent listed in `subagents.predefined_agents` or `workflows.predefined_agents` must pin the same geography, or none of them can pin one. A mismatch in either list is rejected.

The developer can remove the helper's pin or set the same value on all agents, then reference the corrected helper version. The check runs when the agent is saved, and again when an override at session creation changes any of the pins.